Someone searching `com.anthropic.models.beta.messages` for beta-flag constants is looking one level too deep. In the Java SDK for the Claude API, that package is for the request and response types used with `client.beta().messages()`. The constants for beta flags live in the parent package, `com.anthropic.models.beta`, which has no `.messages` suffix, under the name `AnthropicBeta`.

```java
import com.anthropic.models.beta.AnthropicBeta;
```